Two off-topic post titles, "Best Places to Buy Cheap Hiking Gear" and "My Thoughts on the Latest Marvel Movie", were both marked BLOCK by `claude-haiku-5-5` when its prompt held rules for a rollercoaster enthusiast forum. Three on-topic titles were marked ALLOW: one about inversions on steel coasters, one reviewing a coaster at Cedar Point, and one passing along a Six Flags rumor. These results appear in the customization example of "Building a moderation filter with Claude", a Claude Cookbook recipe dated March 3, 2024.